**Q: We submitted a few TestDino audits of our Playwright suite a while back, and now I'd like to look at them again. Is there a way to pull those up through Claude?**

There is, and it is the last step in the preferred flow of the TestDino plugin's `testdino-audit` skill: browsing or retrieving previously submitted audits. On the TestDino MCP server's current tools, Claude is told to call `get_audit_report` with `action: "list"` or `action: "get"`. If the server exposes only the legacy `test_audit` tool, the action names stay the same, so the call is `test_audit` with `action: "list"` or `action: "get"`. Only the tool name differs between the two setups.